**Admin says my role is ready. What do I do now?**

*First week on AWS. I've been given an IAM role for Claude in Amazon Bedrock, but no password or key came with it.*

You get credentials by assuming the role. Start by authenticating through your corporate identity provider, the one named in the role's trust policy. Next, assume the IAM role. AWS STS then issues temporary credentials, and you use those to sign your requests to the `bedrock-mantle` endpoint, which serves Claude through the Messages API.

These credentials are temporary by design. A session under an IAM assumed role lasts 12 hours at most, so don't build anything that expects one session to run longer than that.